Four skills appear on the Claude marketplace page for one meeting-notes plugin, and they split the work by kind of request. Changing notes belongs to meeting-ai-edit-notes, general questions to meeting-ai-overview, recording and transcription to meeting-ai-record-meeting, and connecting or signing in to meeting-ai-setup. The plugin that includes all four is Meeting.ai.